GPU configuration in the Bio-Research plugin's scvi-tools environment reference starts with checking the installed CUDA version using `nvidia-smi` and `nvcc --version`. PyTorch is then installed from the index URL that matches: the `cu118` suffix for CUDA 11.8, `cu121` for CUDA 12.1, and `cpu` for a CPU-only install.

```bash
nvidia-smi
nvcc --version

# CUDA 11.8
pip install torch --index-url https://download.pytorch.org/whl/cu118
# CUDA 12.1
pip install torch --index-url https://download.pytorch.org/whl/cu121
# CPU only
pip install torch --index-url https://download.pytorch.org/whl/cpu
```